**Q: `bun run http` on the Managed Agents TypeScript MCP server dies with `FATAL: MANAGED_AGENTS_MCP_TOKEN must be set`. I did set one. Why the error?**

That message covers two cases in the HTTP mode of the anthropics/claude-quickstarts server (`managed-agents/mcp-server-typescript`). Either `MANAGED_AGENTS_MCP_TOKEN` is missing from `.env`, or it is present but shorter than 32 characters. Since you set a value, count its length first.

Then check where you set it. `bun run http` loads `.env` from the quickstart's own directory, so the token should be in that file. The bearer token is the gate in front of the HTTP server, so rotate it like any API key and don't deploy without TLS.